**Q: I want my own GitHub App for the Claude Code Action, but I'd like to pick the permissions myself instead of using a ready-made manifest. Is there a way to do that, and where do I start?**

Yes. The setup guide for the Claude Code Action (`docs/setup.md` in the anthropics/claude-code-action repository) describes this as "Option 2: Manual Setup". It is meant for people who prefer to configure the app by hand or who need custom permissions. The other route, Option 1, builds the app from a pre-configured manifest.

The starting point depends on who will own the app. For a personal app, open https://github.com/settings/apps. For an organization, open that organization's settings instead. In either place, click "New GitHub App" to begin creating it.